**Why isn't my GitHub repo in my self-hosted sandbox?**

*I moved my agent to a self-hosted sandbox and expected Anthropic to drop my repository and data files into it. The working directory has none of them. Did I miss a mount setting?*

No setting is missing. In Claude Managed Agents (beta, header `managed-agents-2026-04-01`), Anthropic mounts neither files nor GitHub repositories into self-hosted sandboxes. Whatever a particular session needs has to be put there by your own code.

If you start sandboxes with a spawn script (the script that the `ant` CLI calls for each session it claims), make the copy part of that script. Record what the session needs, for example a commit SHA, in the session's `metadata`, look it up at launch, and place the files in the working directory.